A Claude-powered bike-repair chatbot has been live for months, and its conversations are logged to S3. The developer wants test cases for an upcoming prompt rewrite and is about to copy a batch of chats into the repo.

The instinct matches how the `/claude-api build-eval` workflow ranks inputs for an eval, a repeatable test of an app's outputs. Production transcripts or logs are the highest-fidelity source, wherever they live: Datadog, a database, S3 or a logging endpoint.

Before any sample is pulled, the workflow confirms that the data is usable in practice and not merely available today. It asks two questions. Is there a retention policy that will force deletion of this data? Does it contain PII (personally identifiable information) that can't sit in a repo? A yes to either calls for another way of handling the data, such as storing only identifiers and fetching inputs at eval time.